Before Claude can look up attendees or query sessions for a RainFocus-powered event, some setup must already exist: an account on RainFocus, Integration Suite access on that account, and an MCP Profile that has been configured. (MCP Profiles are RainFocus Nexus's OAuth-secured layer for connecting AI agents.) Those are the listed requirements for using the RainFocus connector found in the Claude marketplace.